**JSON field auth fails with a key I added through the Console**

*The vendor expects the API key in the JSON payload. I added it as a Claude Managed Agents environment-variable credential in the Console, and I remember that both header and body are on by default. Still an auth error.*

That default belongs to the API, where omitting `injection_location` enables both. Console-created credentials are header-only by default. Your payload carries the literal placeholder, so the vendor answers with its own authentication error; form fields fail the same way. Tick body injection in the Console form, or `POST` the credential with:

```json
{"injection_location": {"body": true}}
```

As an update, this merges, so header substitution stays on.